**I'm new to this and about to onboard my team to Claude Cowork. Someone mentioned Airtree shared its course. What is that, and why give it away?**

Airtree, a venture capital firm backing founders in Australia and New Zealand, published its internal Claude Cowork onboarding course through its Open Source VC library so that any team could use it. Partner Jackie Vullinghs explained the reasoning behind the library: Open Source VC "is built on a simple idea: anything that helps founders shortcut company-building firsts is worth sharing openly." Internally, Airtree's Data Lead had built a one-hour course that began with basics, moved to connecting existing tools and built up to creating Skills, which Airtree staff use to automate routine tasks.